Searching a codebase by keyword finds code only where the chosen words appear. Semantic search works from meaning instead, so code can be located by what it is about rather than by exact terms alone. For Claude Desktop, the plugin that offers this kind of semantic codebase search is KARP Inspector Lite, which appears in the Claude marketplace under that name.